The founder of a meeting-notes app reads about a large saving in one of Anthropic's published runs and wants to promise investors that same reduction in Claude API spend next quarter.

Those published measurements give the direction and rough size of each cost-optimization effect. They are not guarantees. A figure becomes true for the meeting-notes app only through validation on the app itself.

The founder can use the published result to decide which lever looks worth trying. Before quoting a number, the team establishes a baseline cost per task, applies one change, checks it against the project's eval, and keeps or reverts it. The saving measured that way, with quality read alongside cost, is the one to report. Without an eval or other outcome check, savings cannot be told apart from regressions.